**How Claude chooses the size of an image it processes**

An image sent to the Claude API is not always processed at its original size. Claude picks the largest size that keeps the aspect ratio and satisfies two limits together. The values depend on the model's resolution tier.

| Limit | Standard tier | High-resolution tier |
|---|---|---|
| Maximum edge length | 1,568 px | 2,576 px |
| Visual token budget | 1,568 tokens | 4,784 tokens |

The edge limit caps the length of either side. The visual token limit caps what the image costs, at one token for each 28×28 pixel patch. The cost is `⌈width / 28⌉ × ⌈height / 28⌉`, where the brackets mean rounding up. An image whose cost is above the budget gets resized.

In practice the two limits do not bind equally often. Nearly all photos and screenshots get their final size from the token budget. Only elongated images, such as panoramas or tall phone screenshots, are governed by the edge limit. A 1920×1080 screenshot on a standard-tier model shows the effect: it becomes 1456×819. Scaling the long side to 1,568 px by hand would predict 1568×882, and any coordinates converted on that assumption land noticeably off target.

Padding is the last step. Every image, whether or not it was resized, is extended on its bottom and right edges up to the next multiple of 28 pixels, so 924×1307 becomes 924×1316. That extra strip is empty. Coordinate conversions must use the resized dimensions, since dividing by the padded ones scales every coordinate slightly.